`code-quality` is a made-up Claude Code plugin that serves as the standard plugin example in the plugin-structure skill of the plugin-dev plugin, in the GitHub repository anthropics/claude-plugins-official. One of its skills is `code-standards`. The file `skills/code-standards/SKILL.md` holds the core coding rules, and its last part sends readers to `references/style-guide.md` for comprehensive style guides by language.

```
skills/
└── code-standards/
    ├── SKILL.md
    └── references/
        └── style-guide.md
```